`budget_tokens` thinking and the sampling parameters are two removed Claude API features on Claude Opus 5.6, Claude Sonnet 5.6, Claude Opus 5.5, Claude Opus 5, Fable 5/5.1/5.2, Opus 4.8 and Opus 4.7. Sending `thinking: {type: "enabled", budget_tokens: N}` returns a 400, and adaptive thinking is the substitute. Sending `temperature`, `top_p` or `top_k` also returns a 400, so delete them. One exception exists: Claude Sonnet 5.6 can accept a default value before API version `2026-10-21`.

```json
{"thinking": {"type": "adaptive"}}
```